Form-mode elicitation is the most common kind of request that a Claude Code `Elicitation` hook receives from an MCP server. The hook input has `"mode": "form"` and a `requested_schema` object describing the fields the server wants filled in. This input asks for a username:

```json
{
  "session_id": "abc123",
  "transcript_path": "/Users/.../.claude/projects/.../00893aaf-19fa-41d2-8238-13269b9b3ca0.jsonl",
  "cwd": "/Users/...",
  "hook_event_name": "Elicitation",
  "mcp_server_name": "my-mcp-server",
  "message": "Please provide your username",
  "mode": "form",
  "requested_schema": {
    "type": "object",
    "properties": {
      "username": { "type": "string", "title": "Username" }
    }
  }
}
```